A developer who parses raw responses from the Access Transparency transparency log (beta, served by Anthropic's Compliance API) meets three kinds of data: tiles of hashes, bundles of log entries, and checkpoints, which are the signed statements that commit to the log's contents. The on-the-wire layout of these is specified outside Anthropic, in two C2SP documents. One is tlog-tiles, published at https://c2sp.org/tlog-tiles, and the other is signed note, published at https://c2sp.org/signed-note.